An IT administrator at a publishing house writes a script to store Claude Code settings for the editorial tools team. The URL looks right and the key is valid, yet every call comes back with `404`.

The Claude Code Managed Settings API returns `404` in two situations that have nothing to do with a mistyped path: the request lacks the beta header, or the organization is not enabled for the beta. Every request, including `POST /v1/organizations/claude_code/managed_settings/rbac_groups/{rbac_group_id}`, must carry this header:

```
anthropic-beta: ce-claude-code-managed-settings-2026-10-06
```

He adds the header first. If the `404` persists, he checks whether the organization is enabled for the beta. The API is in beta and available only to Claude Enterprise organizations, so a company on another plan cannot use it at all.